# Troubleshooting: `Not logged in` in Claude Code

**Symptom**

```text
Not logged in · Please run /login
```

A session run by the Claude Desktop app, such as the Code tab or Cowork, words it as `Authentication required · Sign in again to continue`.

**Meaning**

The session has no valid credential. This is one of Claude Code's authentication errors, all of which mean it cannot prove your identity to the API. To see the credential that is currently active, run `/status`.

**Fixes by situation**

- *You have not signed in.* Run `/login` and authenticate with your Claude subscription or Console account.
- *You are in a Claude Desktop session.* Sign in again from the app.
- *You expected an environment variable to work.* Confirm that `ANTHROPIC_API_KEY` is both set and exported in the shell from which you launched `claude`.
- *You signed in from another window.* If that sign-in used your claude.ai account in a Claude Code window with the same configuration directory, an interactive session showing the error picks up the login by itself, with no restart. The exception is macOS before v2.1.286, where the message could remain. On those versions, restart the session that displays it.
- *Your `claude -p` jobs exit with this message when someone signs in again.* If the repeat sign-in is to the same claude.ai account and organization, update Claude Code wherever that sign-in runs. Versions before v2.1.318 removed the stored login during the sign-in, before saving the new one.